When Priya joined a furniture wholesaler as its reporting engineer, her first ticket asked for a backfill of employee Claude usage "since the company signed up," which was in autumn 2025. She wrote a loop that would walk backward one day at a time until it reached that signup date.

The company is a Claude Enterprise organization, so the tool for this job is the Claude Enterprise Analytics API, which reports organization-wide engagement, adoption and cost data and is called with an Analytics API key that has the `read:analytics` scope. Its history has a hard floor: data is available only for dates on or after January 1, 2026. Priya's loop should stop at 2026-01-01, and the finished report should say that it begins on that date, because the 2025 months cannot be filled from this API.